**Keeping the Zoom Video SDK on the client in Nuxt 3**

The Zoom Video SDK must run client-side, so a Nuxt 3 app needs a way to load it there and share it with pages. In the approach from the Zoom plugin for Claude, a page gets the SDK from the Nuxt app instance and then calls `$zoomVideo.createClient()`:

```typescript
const { $zoomVideo } = useNuxtApp();
```

That value is available because a client-only plugin provides it:

```typescript
import ZoomVideo from '@zoom/videosdk';

export default defineNuxtPlugin(() => {
  return {
    provide: {
      zoomVideo: ZoomVideo,
    },
  };
});
```

The file holding this definition is `plugins/videosdk.client.ts`.